Customer-managed encryption keys (CMEK) on Claude Enterprise may not protect typed search terms. Some searches send the terms in the request URL, so they might be recorded in logs outside the customer's key. Examples include search boxes that look up projects, artifacts or members by name. Separately, Anthropic can preserve specific records in three narrow cases, and those preserved records are encrypted with Anthropic's key.